An insurance adjuster dictates notes at the roadside, and an app built on the Claude API turns them into a long damage report. Adjusters want the report sooner. The product owner has some budget to spend but refuses to accept a weaker report, which rules out moving to a less capable model.

Fast mode is the option to look at. It is set with the `speed` field on a request and gives faster output for more dollars. Among the latency levers that trade something away (fast mode, effort, model choice, turning thinking off, limits on the longest task), it comes first, because the same model still does the work and the price is money rather than capability. The developer reads the Fast Mode documentation for parameters, limits and prices, then measures it on real adjuster notes. A specified output shape or lower effort level targets the same wait at no added cost.